**Dishwasher parts buried under supplier data**

Technicians ask an appliance repair assistant on `claude-sonnet-5-6` which pump fits a dishwasher. The parts function forwards the supplier's raw response: pallet codes, audit timestamps, image links and an internal pointer like `r#88213`. Long conversations fill up fast, and answers miss the compatible part.

The fix lies in what the tool sends back to the Claude Messages API in its `tool_result` block. Bloated responses waste context and make it harder for Claude to extract what matters, so the tool should include only the fields Claude needs to reason about its next step. Identifiers should be semantic and stable, such as slugs or UUIDs, instead of opaque internal references. A trimmed record for one part could be:

```json
{"part": "drain-pump-dw400", "fits": ["DW400", "DW410"], "in_stock": true}
```

The slug `drain-pump-dw400` replaces `r#88213`, and the warehouse fields are dropped.